To have images processed natively at up to 2,576 px on the long edge and 4,784 visual tokens, where a visual token is a 28×28-pixel patch, a developer only has to choose a Claude 4.7 or later model. No beta header or client setting is involved, because those models belong to the high-resolution tier automatically. Every other Claude model stops at a 1,568 px long edge and 1,568 visual tokens, known as the standard tier.